When a time limit passes or a user says to cancel, the right move depends on the custom tool call's state. In Claude Managed Agents with async tools (beta), a call still waiting for confirmation should be denied. Otherwise, halt your own work and tell the agent that you stopped the call and whether the outcome is known. The error goes to the script that made the call, while the agent's remaining scripts carry on. The text goes in a `user.custom_tool_result` event whose `is_error` is `true` (Java, PHP: `isError`; C#, Go: `IsError`).